A 10,000-word article summarized from its link uses substantially more of Claude's context window than an ordinary web search query. The reason is that the whole text gets retrieved when Claude is handed a direct link and asked to summarize or analyze it. For people on a free Claude account, one such request can take a significant share of their usage limit, and long documents weigh the most. The retrieval feature involved is web fetch, which works while "Web search" is toggled on.